**Q: Do I have to type in Anthropic's plugin marketplaces by hand when setting up our third-party Claude Desktop deployment? Also, isn't that setting still beta?**

Neither holds as of Claude Desktop v1.40609.0 (2026-08-27). For third-party (3P) deployments, that release added Anthropic's Cowork and Claude Code plugin marketplaces as prefilled entries in the Add menu for `allowedPluginMarketplaces` in the Setup window, so you can pick them from the menu. The same release stopped marking `allowedPluginMarketplaces` as Beta. Two other items lost the Beta label at the same time: the built-in GitHub MCP preset and the `otlpTracesEnabled` key.